Not every custom tool call from a Claude Managed Agents (beta) agent should be executed. Some are cleared to run, some need a decision, and the rest are skipped. For a call that needs a decision, the verdict goes out before any work: send `user.tool_confirmation` with the call's event `id` as `tool_use_id` and `"allow"` or `"deny"` as `result`. A denied call gets no run and no `user.custom_tool_result`. The field that sorts calls into these groups (`allow`, `ask`, anything else) is `evaluated_permission` on `agent.custom_tool_use`. A denial looks like this in Python:

```python
client.beta.sessions.events.send(
    session_id,
    events=[
        {
            "type": "user.tool_confirmation",
            "tool_use_id": event.id,
            "result": "deny",
        },
    ],
)
```